**Default span destination in the Anthropic SDK, and how to name another**

Register an OpenTelemetry tracer provider (the object that creates spans and hands them to your exporter), and the Anthropic SDK uses it with your calls left as they are. When you would rather name a particular provider, each language has a spelling for that choice. Go has `option.WithTracerProvider()`, Rust has `OpenTelemetry::tracer_provider()`, C# has `AddSource("com.anthropic.sdk.csharp*")`, and TypeScript, Java and PHP have `tracerProvider`. Python calls the option `tracer_provider`:

```python
from anthropic import Anthropic
from opentelemetry.sdk.trace import TracerProvider

provider = TracerProvider()
client = Anthropic(open_telemetry={"tracer_provider": provider})
```